When a registry data point is being extracted incorrectly from patient charts, a trained clinical abstractor can often explain the cause: which edge cases arise, how the finding gets documented, and what the prompt leaves out. Carta Healthcare feeds that explanation directly into how Claude handles the field in question. The route for this is the prompt, which carries the abstractors' clinical expertise into Claude's reasoning. The system that works this way is Lighthouse, the company's platform for clinical data abstraction, meaning the conversion of patient records into registry-ready data.